At a large retail chain, the daily Claude Code export stops short even with the page size set to its maximum of 1000 records. The maintainer needs every row for an adoption report.

The Claude Code Analytics API handles large organizations with cursor-based pagination, where each response returns a token pointing to the next batch. Send the first request, optionally with `limit`. When `has_more` is `true`, send `next_page` back as `page`, and continue until `has_more` is `false`.

This Python loop uses the `requests` library and a Console Admin API key:

```python
import os
import requests

url = "https://api.anthropic.com/v1/organizations/usage_report/claude_code"
headers = {
    "anthropic-version": "2026-10-21",
    "x-api-key": os.environ["ANTHROPIC_ADMIN_KEY"],
}
params = {"starting_at": "2025-09-08", "limit": 1000}
records = []
while True:
    body = requests.get(url, headers=headers, params=params).json()
    records.extend(body["data"])
    if not body["has_more"]:
        break
    params["page"] = body["next_page"]
```

Follow-up requests keep the same `starting_at` date.